Newly hired as an engineering manager, Hana wants an inventory of her company's error tracking account: which projects exist, which code repositories are connected and which environments report in. The `sentry-api` skill reference in Anthropic's claude-tag-plugins repository lists six Sentry organization endpoints that cover this, where `{org}` is the organization slug:

```
GET /api/0/organizations/
GET /api/0/organizations/{org}/
GET /api/0/organizations/{org}/projects/
GET /api/0/organizations/{org}/repos/
GET /api/0/organizations/{org}/environments/
GET /api/0/organizations/{org}/tags/{key}/values/
```

The first call shows the organizations that her token can see, and the second gives one organization's details. `projects/` lists the projects in the organization and takes the parameters `cursor` and `query`. `repos/` shows linked source repositories, which are used for commit and release linking. `environments/` lists environments seen across the organization. The last path returns the distinct values of one tag key across the whole organization.